**Q: If I recall an old Claude Code prompt that had a big paste in it, does Claude get the real content or just that `[Pasted text #N]` label?**

Claude gets the real content. When you bring back a prompt from history that included pasted text and submit it again, Claude Code resends the full paste. You don't need to find the original text and paste it a second time.

There is one exception to know about: the stored content may have been cleaned up since you first sent it. In that situation Claude Code does not pass the literal `[Pasted text #N]` string along to Claude.